After updating Claude Code, a freelance web developer looks in the top level of his home folder for a backup copy of his configuration and wonders where new ones are being kept. He juggles many clients, so he has also been annoyed that the list of past conversations started out so short.

Claude Code 2.1.47 changed both things. Config backup files moved from the home directory root to `~/.claude/backups/`, a move made to reduce home directory clutter (anthropics/claude-code#26130). That folder is where he should look.

The resume picker, the list used to choose an earlier session to continue, had shown 10 sessions initially. Version 2.1.47 raised that initial count to 50 for faster session discovery (anthropics/claude-code#26123).